Every record in a Claude Code usage report from the Admin API has one thing in common: the usage it describes was authenticated against your Claude Console organization. Records may still differ in the type of customer account they show, which is either `api` or `subscription`. An analyst who splits a report by account type is therefore dividing Console-authenticated usage only. The Claude Code Analytics API field that holds this two-valued label is `customer_type`.